A loan pre-qualification bot fetches an applicant's figures through a tool. A rules engine then makes the call, and the backend drops its verdict, "Refer to senior underwriter," into the conversation as a bare instruction from the system, right behind the lookup output.

On Claude Opus 5.6, a decision or handoff note sent in a system message after tool results should get an introductory line. The developer puts a short sentence ahead of the verdict, so that the message text reads:

```text
The following is the underwriting system's decision for this application.
Refer to senior underwriter.
```

The wording above is this app's own. The step appears in the Claude Opus 5.6 migration checklist for all starting models, so it applies to Messages API code coming from Claude Opus 5.5, an older Opus model, or Claude Sonnet 5 and later.